Eager to stop clicking through settings screens, a developer at a telescope-rental service sits down to script the upkeep of the company's Claude account. Several administrative APIs look relevant, and it is unclear what to do on day one.

The order on Claude Platform is credential first, API second. A program that manages an organization needs an Admin API key or token before anything else. In a Claude Console organization, Console Admin API keys manage the whole organization, and only admins create them. In a Claude Enterprise organization, an Enterprise Admin API key works through the APIs that its scopes cover.

With the credential in hand, the script calls whichever API handles the task: the Admin API for managing members, the Usage and Cost Analytics API for token usage and cost, or the Compliance API for activity records.